The workspace dropdown at the top of the Claude Console's Data retention page picks which workspace receives a key under customer-managed encryption keys (CMEK) on Claude Platform on AWS. After choosing the workspace, select the key under **Encryption key** and click **Save**. Then tick the checkbox confirming that you have read the CMEK documentation and click **Confirm**. The console shows **Workspace settings updated.** From then on the key is bound to that workspace permanently.